"Do we have to tear this out?" asks the solo developer of a photography-critique app on Claude Haiku 5.5. Her code summarizes older feedback and keeps recent exchanges verbatim.

She does not have to. This keep-tail scheme, like background compaction that swaps a summary in later, fails the preserved-thinking check because the retained `thinking` blocks no longer match their history. Keeping it is still a legitimate choice, in one of two ways. She can strip thinking from the retained turns deterministically and record the strip, or send `drop_block`. Both lose the same reasoning; the strip is explicit, while `drop_block` is one field.

First measure the cost with `drop_block` set in the eval runner's configuration, comparing scores and token usage, and record the decision. In production, the field enforces the check on every request carrying it, so fix other history edits first.